After months of experiments for a tutoring app, Noor's design workspace is crowded with abandoned drafts, an old color scheme and a test project nobody uses. She wants to know what can be removed through the plugin she uses with Claude.

The Subframe plugin includes eight deletion tools for its design objects, as shown in its Claude marketplace listing:

- `delete_canvas`
- `delete_component`
- `delete_design_document`
- `delete_folder`
- `delete_page`
- `delete_project`
- `delete_snippet`
- `delete_theme`

Noor's abandoned draft pages match `delete_page`, and the unused test project matches `delete_project`. A theme is where Subframe keeps design tokens, so `delete_theme` is the tool named for removing one. Design documents, which record design decisions that new screens build on, have `delete_design_document`. Fonts, icons and images have separate delete tools of their own.